"Do I have to create new accounts for all forty engineers?" an IT administrator at a furniture retailer asks when the product team requests Claude. She already controls who can use what through the company's Google Cloud permissions, and she wants to keep working with those.

Claude Models on Google Cloud (Anthropic managed) works with existing Google Cloud IAM credentials, the credentials that her engineers already use on Google Cloud. Anthropic's stated reason is that teams can stay within the tools and permissions they already manage. Anthropic operates this service, which it announced as generally available on October 22, 2026, but authentication comes from Google Cloud. The engineers use their current IAM credentials to reach the full set of Claude Platform features, and the administrator continues to work in the tools she knows.